**Q: When does the k12-lesson-differentiation skill actually produce the documents? Do I wait through several rounds?**

No, the build takes a single turn. In Anthropic's k12-lesson-differentiation skill, kept in the anthropics/k12-teacher-skills repository, that stage is Step 5 (Output). Its timing depends on how the teacher answered the earlier offer of a quick draft. A teacher who chose the full set gets Step 5 immediately. A teacher who asked for a draft sees the design as chat text first, can request changes there, and Step 5 then runs in the turn the teacher approves the draft. Either way, the result is one teacher-facing differentiation plan and three student tier documents for below, at and above grade level.